Ingrid, a freelance mobile developer with a delivery due Thursday, has signed in to Claude Code four times in a row. Each time the same text comes back: `Your account is on hold`.

A fifth attempt won't change the result. The message means her Claude account has been suspended, and the hold sits on the account, not on the login, so signing in again with the same account doesn't clear it.

She can keep working while the hold is resolved if she has another credential that the hold doesn't affect. With a second Claude account, she runs `/login` in Claude Code and signs in with that one. With an unaffected API key, she sets it in the `ANTHROPIC_API_KEY` environment variable. The link in the message, https://claude.ai/restricted, is where she views or appeals the hold itself.